Traveler traffic is the ranking used when a keyword is searched across airports and cities together on the Amadeus Travel Builder APIs. The keyword can be a name or an IATA code, so one typeahead (a field offering matches during typing) serves both kinds of place. To write application code for this unified search, Amadeus's Claude plugin Amadeus Travel Builder includes `airport-city-search`.